Switching to a new bucket name for Enterprise Frontier Safeguards (beta) storage on Amazon S3, for instance after the check "Another organization's External Storage" fails, means beginning the connection over in the Claude Console. Resuming through **Finish setup** carries forward the bucket name and AWS account you typed earlier. The option that accepts a fresh name is **Connect storage**.